**Q: Is there a reusable shape for a good Agent Skill description? I keep staring at a blank line.**

An effective pattern has two parts: list the capabilities, then add a clause beginning "Use when" that names the triggers. This example goes in the YAML frontmatter of `SKILL.md` for a PDF processing Skill:

```yaml
description: Extract text and tables from PDF files, fill forms, merge documents. Use when working with PDF files or when the user mentions PDFs, forms, or document extraction.
```

The opening sentence tells Claude what the Skill can do: extraction, form filling and merging. The closing one says when to select it, covering both a working context (PDF files) and things a user might mention (PDFs, forms, document extraction).